One subsidiary's transcripts kept failing, so a furniture manufacturer's engineer paused the whole group's session-analytics job and began drafting a support ticket. The subsidiary's self-managed encryption key had been disabled.

Both steps go further than needed. When an unusable customer-managed encryption key makes the Claude Compliance API return persistent "Captured content is temporarily unavailable. Try again shortly." 503s, the effect is limited to that organization's transcripts of local sessions, which are sessions run on users' machines. Transcripts in the other linked organizations can still be read, and session metadata is unaffected everywhere, the subsidiary included.

The job should stop walking only the subsidiary's transcripts and carry on with everything else. The first check belongs in the company's key management service. The ticket can wait: contact your Anthropic representative about this case, with the `request-id` response header, only if the error continues while the key is usable.